**Body fields in cloud token-counting requests**

`messages`, `model`, `system`, `thinking` and `tools` are the body fields in Anthropic's sample Claude token-counting requests for Google Cloud (Anthropic managed), Google Cloud (Google managed) and Microsoft Foundry, matching the sample for api.anthropic.com. `system` is an array of text blocks, `thinking` is `{"type": "adaptive"}`, and each tool has a `name` and an `input_schema`. The Google managed sample adds `anthropic_version`.

```json
{
  "messages": [{"content": "Hello, world", "role": "user"}],
  "model": "claude-opus-5-5",
  "system": [{"text": "Today's date is 2024-06-01.", "type": "text"}],
  "thinking": {"type": "adaptive"},
  "tools": [
    {
      "input_schema": {
        "type": "object",
        "properties": {"location": {"type": "string"}},
        "required": ["location"]
      },
      "name": "name"
    }
  ]
}
```